A no-code workflow builder lets a florist's staff chain steps together, and one step calls the Claude API to draft delivery messages. When that step fails, the builder displays the response text on screen but gives no view of the response headers. The developer wants an identifier for each failed call so that failures can be told apart, and assumes it is out of reach.

It is in the text already on screen. Starting August 19, 2025, the Claude API included request IDs directly in error response bodies. The existing `request-id` header stayed in place, so the ID of a failed call appeared in two locations. Code that read the `request-id` header still had it available, and tools that exposed only the body gained access to the ID. The florist's developer can take it from the error body; the Error shapes reference describes the format.